**The entity-compliance skill on international jurisdictions**

The entity-compliance skill in Anthropic's claude-for-legal corporate-legal plugin tells Claude to always handle international jurisdictions through its custom definition flow, the process that asks the user for filing details and saves them under `custom_jurisdictions` in the tracker. The skill explains that "International filings vary enormously by jurisdiction." Filing type, cadence and fee are to be confirmed with the local filing agent or registered office agent before the tracker is populated.